**A bot auto-merges dependency updates into the repo that our Claude Managed Agents sessions mount. Does that matter for the agent's skills?**

It does. When a session on a cloud sandbox mounts a repository through the `github_repository` resource, the platform loads the skills in its root `.claude/skills/` directory at session start, and no review step sits in between. Those skills are agent instructions, so whatever can land a commit can change what your agent is told to do. A compromised dependency is one such route. A contributor and a merged external pull request are two more, and any of them can add a skill or edit an existing one. Count the repository as part of your trust boundary, and mount only repositories that you trust.